A supervisor at a county human services office has a backlog of questions from residents, many of which arrive after the office closes. He wants people to get answers sooner, while his caseworkers continue to decide who qualifies for help.

Anthropic's Claude for government page presents a resident-services use case for this situation. A plain-language assistant handles questions on food assistance, health coverage, and housing support around the clock. Anthropic frames the aim as clearing the backlog and answering residents the same day.

Two kinds of matter go to a person. The assistant hands eligibility decisions to a caseworker, and it does the same with incomplete cases.